The terms for zero retention on Claude's most capable models were accepted last week, so the developer of a ski resort's trail-report writer marks the task as finished. Nobody has created any cloud storage for it, and the workspace still uses the storage that Anthropic runs.

The task is still open. Enterprise Frontier Safeguards (EFS), the beta Zero Data Retention offering on Claude Platform for eligible organizations, requires a bucket that the customer owns. On Anthropic-managed storage, Anthropic stores encrypted copies of the workspace's prompts and responses, and for that reason the workspace isn't on EFS.

What remains is to follow the EFS setup guide for the platform and set up customer-owned storage. The resort's bucket then receives the Sealed Safety Data: prompts, responses, and model reasoning, encrypted in Anthropic's format.